`~/.claude/remote/` holds these folders when a Claude Desktop SSH session runs Claude Code on a Linux or macOS remote machine. They sit in the home directory of the user that Desktop logs in as:

- `~/.claude/remote/srv/` holds Desktop's helper program, `server`, in one folder per version.
- `~/.claude/remote/ccd-cli/` holds Claude Code, in one file per version.
- `~/.claude/remote/run/` holds the helper's socket, its log, and the token that Desktop presents to the helper.
- `~/.claude/remote/plugins/` holds the plugins, skills, and MCP server values that Desktop copies.